**If a code map playground is built for my real repo, it shouldn't try to show every file, correct? I figured a couple dozen components at most.**

Correct. For a specific codebase, the code map template of the playground skill (Playground plugin, Anthropic's claude-plugins-official repository) says to pre-populate 15-25 key components as nodes, each with its real file path. It calls for 20-40 connections based on actual imports or calls in the code. Layers should be logical groupings such as UI, API, Business Logic, Data and External. The template also lists view presets to include: "Full System", "Frontend Only", "Backend Only" and "Data Flow". Nodes are arranged in horizontal bands by layer, with consistent spacing.